Nine tools are available to Claude for work in a Customer.io workspace. Three handle reads, writes, and deletes: `cio_read_api`, `cio_write_api`, and `cio_delete_api`. Two give access to skills kept current on the server, `cio_skills_list` and `cio_skills_read`, and `cio_schema` provides schema lookup. The remaining three are `cio_auth_status`, `cio_feedback`, and `cio_prime`. This set is the full tool list of the Customer.io connector in the Claude marketplace.